Halfway through writing a runbook, an infrastructure engineer for an airline crew-scheduling assistant notices that his steps for storage and keys were copied from pages about the Claude Console. The assistant reaches Claude through Amazon Bedrock, so he doubts that the steps for Anthropic's enterprise safeguards will carry over.

His doubt is correct. Enterprise Frontier Safeguards (EFS) on Amazon Bedrock, currently in beta, is set up by following AWS's guide:

https://docs.aws.amazon.com/bedrock/latest/userguide/anthropic-efs-enterprise-data-controls.html

The same AWS guide is the reference for storage, for keys and for Safety Cases on Bedrock, because the other pages of Anthropic's EFS guide are written for the Claude Console. He should rewrite those runbook sections from the AWS guide and include the step that connects the airline's own Amazon S3 bucket, since EFS isn't live without it even when Bedrock shows `enabled`.